**Selecting a host process by path takes an extra agent setting**

Suppose a service on a virtual machine will call the Claude API through SPIRE federation and needs a registration entry, which maps its selectors to a SPIFFE ID. Pods would typically use `-selector k8s:ns:inference -selector k8s:sa:worker`, meaning namespace and service account, but a workload outside Kubernetes is matched at host level. Matching on user ID looks like `unix:uid:1000`. Matching on path works only after `discover_workload_path = true` is set in the SPIRE Agent's unix workload attestor configuration; the selector for it is `unix:path`.